**How to override individual memory tools in `anthropic_beta_bedrock_agent`**

The `anthropic_beta_bedrock_agent` resource of the Anthropic Terraform provider defines a Managed Agents agent on Amazon Bedrock. These steps adjust single tools in its memory toolset.

1. Add an entry named `memory_toolset_20261030` to the `tools` list. Both of its attributes are optional: `default_config` applies to all tools in the set, and `configs` lists per-tool overrides. A null `configs` is treated as an empty array.
2. Write one `configs` entry for each tool that should differ from the default. The required `name` takes one of seven values: "memory_list", "memory_read", "memory_search", "memory_write", "memory_str_replace", "memory_append" or "memory_delete". A tool can have at most one entry.
3. Set `enabled`, `permission_policy` or both in the entry. The Boolean `enabled` decides whether the tool is enabled and available to Claude. Either attribute overrides `default_config` for that tool.
4. Include `type` only if you want to. It is optional, takes the same seven values and must equal the entry's `name`.

```terraform
tools = [{
  memory_toolset_20261030 = {
    configs = [
      { name = "memory_delete", enabled = false },
      {
        name              = "memory_write"
        type              = "memory_write"
        permission_policy = { always_ask = {} }
      }
    ]
  }
}]
```

This fragment disables "memory_delete" and gives "memory_write" the `always_ask` policy. The second entry sets `type`, and its value repeats `name` exactly, as the rule requires. The five tools without entries follow the toolset's default configuration.